**Q: Building a dashboard. Where does the Claude API report remaining fast mode capacity?**

In six response headers, three for input tokens and three for output tokens:

| Header | Meaning |
| --- | --- |
| `anthropic-fast-input-tokens-limit` | Maximum fast mode input tokens per minute |
| `anthropic-fast-input-tokens-remaining` | Fast mode input tokens left |
| `anthropic-fast-input-tokens-reset` | When the input token limit resets |
| `anthropic-fast-output-tokens-limit` | Maximum fast mode output tokens per minute |
| `anthropic-fast-output-tokens-remaining` | Fast mode output tokens left |
| `anthropic-fast-output-tokens-reset` | When the output token limit resets |

These describe the dedicated rate limit for fast mode, the `speed: "fast"` option, which is separate from standard rate limits. To look up your organization's fast mode limits without making a request, open the Rate limits page in the Claude Console.